A market research firm wants an agent to take a survey export, clean it, and hand back a finished summary file. So far the developer pastes rows into the prompt and copies results out of the agent's replies.

A self-hosted Claude Managed Agents server can copy files into and out of the agent's sandbox through the Files API, which is in preview. This requires copying to be on: it starts with the Files API on Docker Compose and is a separate step on Kubernetes.

For input, the developer attaches the export as a session resource. It appears under `/mnt/session/uploads`, where it is read-only, so the agent can't edit it in place. For output, clients can download whatever the agent writes under `/mnt/session/outputs`. The server itself tells the agent about the outputs directory, and the summary becomes downloadable once written there.